**Claude Tag**

Claude Tag is a way for teams to work with Claude inside Slack. It is in beta and is available on the Team and Enterprise plans. Members use it by tagging @Claude in a Slack channel and delegating a task, which leaves them free to focus on other work. Claude builds its context from the channels that it is in.